**`InputRequiredResult` and Multi Round-Trip Requests**

`InputRequiredResult` is the result in which a Model Context Protocol (MCP) server embeds input requests for sampling, elicitation or list-roots, following Multi Round-Trip Requests (MRTR, SEP-2322). On Streamable HTTP in revision 2026-07-28, it is the route for these server-to-client interactions, because the server MUST NOT send independent JSON-RPC requests on a Server-Sent Events (SSE) stream. Protocol versions `2025-03-26` through `2025-11-25` worked differently: servers could send such requests on SSE streams.